The tests have just finished, and the application must decide which message carries the outcome back to Claude. The answer lies in what Claude did last. A pending `wait` call means that both answers travel together:

```json
{ "role": "user", "content": [
  { "type": "tool_result", "tool_use_id": "toolu_02", "content": "A result arrived." },
  { "type": "tool_result", "tool_use_id": "toolu_01", "content": "227 passed, 1 failed: test_login" }
] }
```

If Claude was calling other tools, the outcome joins the application's next message. If Claude had ended its turn, a new `user` message delivers it. These are the delivery cases for async tools on the Claude Messages API.